**What exactly goes inside a resource file for `ant apply`? Is there a special manifest wrapper?**

The file holds the request body that you would send to that kind's create endpoint in the Claude API. You can write it as YAML, JSON or Markdown, and in Markdown the frontmatter is the body.

Skills are the one exception. A skill is a directory with `SKILL.md` at its root, conventionally under `skills/`, and `ant apply` uploads the directory as one bundle. For example, `skills/pr-summary/SKILL.md` has `name` and `description` frontmatter:

```markdown
---
name: pr-summary
description: Summarize a pull request's changes and risks in the team's review format.
---

# PR summary

List what changed, why, and anything a reviewer should look at closely, in three short sections.
```

The command requires `ant` CLI version 1.30.0 or later.